The create call succeeded, yet the agent has not touched any task. In the Claude Managed Agents beta this is the expected result when the request contained no `initial_events`. Such a session has merely been registered, and it waits for a user event before any work happens. Execution comes from events, and the session is the state machine that keeps track of how far things have progressed.